`/phone/monitoring_groups` is the collection path for monitoring groups in the Zoom Phone API, and it accepts two methods. A GET request returns a list of the monitoring groups on an account, under the operation ID `listMonitoringGroup`. A POST request creates a monitoring group, under the operation ID `createMonitoringGroup`. Both appear in the Monitoring Groups tag of the Zoom plugin's Phone endpoint inventory in Anthropic's knowledge-work-plugins repository.

```
GET  /phone/monitoring_groups
POST /phone/monitoring_groups
```